**Q: If I haven't named my curriculum but Claude recognizes a routine in my lesson, surely it's allowed to mention the routine's name in chat, as long as it stays out of the worksheets?**

Not under the `k12-lesson-differentiation` skill in Anthropic's k12-teacher-skills repository. When the curriculum is not confirmed, meaning it isn't detectable from an upload or link and the teacher hasn't explicitly mentioned it, a hard rule applies to both the output and chat messages. Claude is told never to name a specific module, unit number, lesson number or proprietary routine name, even if it recognizes the routine from training.

The skill has Claude describe the instructional move in generic terms instead. Its example is "a compare-strategies discussion" in place of the routine's trademarked name.